**If I give Anthropic inline keys for my Kubernetes cluster, won't it still try to call `issuer_url` and fail on our internal hostname?**

No. When a Workload Identity Federation (WIF) issuer for the Claude API is in `inline` JWKS mode, meaning you pasted the cluster's keys into its configuration, Anthropic never attempts to reach `issuer_url`. The field has one job in that mode: Anthropic compares it with the `iss` claim of the incoming JWT. An internal address such as `https://kubernetes.default.svc.cluster.local` therefore works, provided it matches the issuer in your pods' tokens.

The choice changes if your issuer can be reached publicly. In that case, configure discovery mode on the issuer instead of pasting keys:

```json
"jwks": {"type": "discovery"}
```